Suppose you run `/cd` in Claude Code v2.1.345 or later and move to a directory whose settings define command hooks found nowhere else. Those hooks receive the new directory when they use the project path placeholder. This is an exception to the normal rule, under which the value is the directory where the session began, or the worktree for a session started with `--worktree`. The placeholder that behaves this way in hook commands is `${CLAUDE_PROJECT_DIR}`.